Reports is a feature of Aura Intelligence's workforce analytics platform that lets clients create a personalized data set and receive it on a personalized schedule. In Anthropic's case study, Aura technical leader Setareh Lotfi said: "Private equity funds have a very different use case than a hedge fund. Whether you're a private equity fund closely monitoring a small set of companies, or a hedge fund looking for macro industry trends, our new Reports feature will keep you updated."